`SYSTEM` is the constant holding the system prompt in Anthropic's Python inventory agent for the Claude API. Its text asks Claude to reflect on each tool result and to plan before acting, which prompts reasoning between tool calls. The agent supplies it through the `system` parameter on every request to `claude-opus-5-6`, next to adaptive thinking.

```python
SYSTEM = (
    "After each tool result, reflect on what it shows and "
    "plan your next step before you act."
)
```

```python
thinking={"type": "adaptive", "display": "summarized"},
system=SYSTEM,
```